**I'm an admin, so why is my token limited?**

*My `flagged_messages:read` token covers every workspace in our Claude Console organization. I assumed that meant it could open all our messages.*

Workspace coverage is broad, but on Claude Platform an access token for the beta Safety Cases API still has two limits on message reads.

First, a message is readable only when one of your organization's Safety Cases lists it. Second, the token can't read a message that you sent with a user profile, and that request returns a 404 error.

For a user-profile message, look outside the API. Anthropic writes that message's Transcript file to the workspace's Case bucket, provided the workspace has one. Some Enterprise Admin API keys can also read such messages in some organizations.